**Reading a Foundry resource after moving to Java SDK v3**

Fetching the resource of a `FoundryBackend` takes two edits when Claude API code moves from v2 to v3 of the Anthropic Java SDK: the method name drops `get`, and a nullable result turns into an `Optional`.

```java
// v2
String resource = backend.getResource();

// v3
Optional<String> resource = backend.resource();
```

Calls to `getTimeout()`, `getOpenTelemetry()`, `getFallbackState()`, `getFollowRedirects()`, and `getResponseValidation()` on `RequestOptions` need both edits too. Their v3 names, in the same order, are `timeout()`, `openTelemetry()`, `fallbackState()`, `followRedirects()`, and `responseValidation()`.